**`verbatimPrompts` option**

`verbatimPrompts` is an option that version 0.3.280 added to the Claude Agent SDK for TypeScript. It causes prompts to be delivered as written. There is no `@path` expansion and no slash-command dispatch, and on current CLIs no ambient attachments go along with the prompt. The option was released for Claude Code 2.1.248 and later.